An online plant nursery is adding care-tip emails to its PHP shop. The developer assumes that valid AWS keys are enough for the service to work out where his calls belong, so he supplies credentials and a region and nothing else.

Claude Platform on AWS, Anthropic's own API reached through AWS authentication and billing, needs one more value: the workspace ID, which routes requests to your Claude workspace. It is required and has no default, so leaving it out makes the client throw at construction time. He can set the `ANTHROPIC_AWS_WORKSPACE_ID` environment variable alongside `AWS_REGION` and call `new Anthropic\Aws\Client()` with no arguments, or pass both values directly:

```php
$client = new Anthropic\Aws\Client(awsRegion: '...', workspaceId: '...');
```

If the ID is present but wrong, construction succeeds, and a wrong `workspace_id` is one of the things to check when a 403 comes back.